**npm or CDN: two ways to load Zoom Meeting SDK Web Client View**

Client View is the full-page meeting mode of the Zoom Meeting SDK for Web, controlled through the `ZoomMtg` object. The Client View skill in the partner-built Zoom plugin (anthropics/knowledge-work-plugins) shows two installation routes.

The npm route needs one package and one import. The package is `@zoom/meetingsdk`, and `ZoomMtg` is a named export of it:

```bash
npm install @zoom/meetingsdk --save
```

```javascript
import { ZoomMtg } from '@zoom/meetingsdk';
```

The CDN route uses six script tags. Five vendor libraries come from the `lib/vendor/` folder on `source.zoom.us`, and the meeting script follows them. `{VERSION}` is a placeholder for the version being loaded.

```html
<script src="https://source.zoom.us/{VERSION}/lib/vendor/react.min.js"></script>
<script src="https://source.zoom.us/{VERSION}/lib/vendor/react-dom.min.js"></script>
<script src="https://source.zoom.us/{VERSION}/lib/vendor/redux.min.js"></script>
<script src="https://source.zoom.us/{VERSION}/lib/vendor/redux-thunk.min.js"></script>
<script src="https://source.zoom.us/{VERSION}/lib/vendor/lodash.min.js"></script>
<script src="https://source.zoom.us/zoom-meeting-{VERSION}.min.js"></script>
```

The URL patterns differ in where the version sits. For the vendor files it is a path segment, while for the meeting script it is part of the file name, `zoom-meeting-{VERSION}.min.js`.

A separate call sets the CDN path during initialization:

```javascript
ZoomMtg.setZoomJSLib('https://source.zoom.us/{VERSION}/lib', '/av');
```

This step is optional and is intended for China or custom hosting. The skill's initialization example leaves the line commented out, placed after the browser compatibility check and before the WebAssembly modules are preloaded.